An old Secret from the original installation may still be sitting in the cluster of an esports league, whose engineer has just received a new token for rerunning the installer against the right connection to Claude. This is the setup token step of correcting a Claude Enterprise MCP tunnel's ID on Helm, for an install whose certificate authority was created by setup. The token comes from an Owner and belongs to the correct tunnel.

The commands remove any earlier `tunnel-setup` Secret, then create it again from a token pasted at the prompt:

```bash
kubectl -n mcp-tunnel delete secret tunnel-setup --ignore-not-found
(
  printf 'Setup token: '; read -rs TOKEN; echo
  [ -n "$TOKEN" ] && printf %s "$TOKEN" |
    kubectl -n mcp-tunnel create secret generic tunnel-setup \
      --from-file=setup-token=/dev/stdin
)
```

Success shows as `secret/tunnel-setup created`. With another install name, that name replaces `mcp-tunnel`.